**Q: A client invited me to their Claude Docs doc, and I'd love Claude's help with it. If I click "Start chat," does Claude act with the owner's permissions? And does the conversation end up in their account?**

No on both counts. When you're invited to a doc made with Claude Docs or a sheet made with Claude Sheets and you click "Start chat," Claude's limits come from the access you were given. It can do some of what that access allows, so don't expect it to cover every action you could take yourself.

Whatever Claude reads from the doc or sheet becomes part of a chat in your own account. For a sheet, use a browser, because the button isn't in Claude Mobile.